Team usage analytics and Monitoring with OpenTelemetry are two reference guides linked from Claude Academy's "Set up and govern Claude Code" page. Both relate to tracking Claude Code use across an organization. The first covers usage analytics for a team, and the second covers monitoring by means of OpenTelemetry.